**Q: I'd rather build Anthropic's `ant` CLI from source with my Go toolchain. What's the module path, and where does the binary end up?**

Building from source works with `go install`, provided your toolchain is Go 1.26.11 or later. Note the `v2` segment in the path:

```bash
go install github.com/anthropics/anthropic-cli/v2/cmd/ant@latest
```

Go writes the `ant` binary to `$(go env GOPATH)/bin`. That directory has to be on your `PATH`, so add it if it is missing:

```bash
export PATH="$PATH:$(go env GOPATH)/bin"
```

This method installs the latest `ant` CLI, which is the version you need when you sign in with the `org:admin` scope to manage a Claude Console organization.